**My migration job emits logs every few seconds. After an omitted response, where do those go if only the first running result has been sent?**

Nowhere yet. With async tools on the Claude Messages API, the first running result is the `tool_result` with `status: "running"` that you send right after Claude calls the slow tool, and output doesn't belong in it. If you left Claude's response out of `messages`, that block is still in your last `user` message, which can contain only one result for the call. So when the new result is also running, leave the block as it is, keep waiting, and include the logs in the call's final result. If Claude needs the logs earlier, send the request again and deliver them as a late result after Claude's response.